An engineer at a freight company reaches Claude through Claude Platform on AWS. His dispatch app attaches photos of damaged pallets to requests, and it resends each photo whenever a clerk asks a follow-up question. He also plans an agent that writes damage summaries as files, and he needs to know whether reusable uploads exist on his platform.

They do. The Files API, which stores a file once and returns a `file_id` for reuse, is available on Claude Platform on AWS with both the Messages API and Managed Agents, on all models.

He uploads each photo once, then refers to its `file_id` in an `image` block of a Messages request. In Managed Agents, the same kind of reference goes in an `image` block of a `user.message` event. Summaries that the agent writes to `/mnt/session/outputs/` can be downloaded with the Files API.